PCB Checker for KiCad, a plugin in the Claude marketplace on claude.com, has Claude run the rule checks that belong to KiCad itself, according to the plugin's listing. The listing says that Claude then tells the user two things: what needs fixing and where it is. These checks are meant for a KiCad board or schematic before the circuit board is ordered.